The VideoDB connector's listing in the Claude marketplace suggests three prompts to try. The first is "Break down this video shot by shot: framing, on-screen text, and pacing." The second reads "Find where they discuss pricing in this video and combine those moments into one clip." The third is "Transcribe this video and add in captions."